Claude Security, the managed product, is a hosted scanning service available on the Enterprise plan. It monitors the repositories that an organization connects to it. Despite the shared name, it is distinct from the Claude Security plugin for Claude Code, which runs a multi-agent scan that you start in a session, from your shell, or in GitHub Actions. The managed product is also the option for running scans on Claude Mythos.